A construction firm's developer searches for a per-call flag. She wants her site-inspection agent safeguarded while a throwaway spreadsheet macro carries on as before, and both currently share an older workspace marked **Legacy ZDR**.

Enterprise Frontier Safeguards (EFS), in beta on Claude Models on Google Cloud (Anthropic managed), is turned on for a whole workspace. It then applies to every request to every model there. To use EFS for only part of the traffic, she separates the two tools into different workspaces.

Two workspaces are unavailable for it. The Default Workspace can't use EFS. The existing workspace on **Legacy ZDR** (Legacy Zero Data Retention) can't select the **Enterprise Frontier Safeguards** card in the Claude Console. She creates a new workspace, selects that card during creation, and sends the inspection agent's requests there.